**Is there a single merge rule I can memorize for web tool settings when several agents share one Managed Agents session?**

There are three, depending on the setting. In a Claude Managed Agents (beta) multiagent session, the `web_search` and `web_fetch` settings that apply to a thread combine like this:

- `allowed_domains`, the only hosts a tool may reach: a host is reachable only when every applicable list covers it.
- `blocked_domains`, the hosts a tool may never reach: the lists add up, so a host on any one of them is blocked.
- `max_content_tokens` (the cap on fetched page content for `web_fetch`) and `user_location` (search localization for `web_search`): these are never combined. A thread uses one value, taken from its own tool configuration first, then from the calling agent, then from the session's agent.